**Q: I added a local MCP server under Settings > Developer in Claude Desktop, with an API token in its config. If I open an SSH session, does that token get sent to the remote machine?**

It depends on where the token is. A server added under **Settings > Developer** runs on the host in an SSH remote session, so Claude Desktop sends the host the server's command, its arguments, and some of its environment variables. The variables that go are those whose names start with `MCP_`, plus a few fixed logging and runtime names such as `DEBUG` and `NODE_ENV`. Other environment variables aren't sent. A token passed as an argument, or stored in an `MCP_` variable, therefore reaches the host.